### Old scores, new judge prompt

**Asker:** I rewrote the rubric our LLM judge uses in a Claude eval because it was too vague. The cases are identical, so last quarter's baseline is still a fair reference point, right?

**Answer:** No. A rubric rewrite is a grader change, and scores from before and after a grader change are not comparable, even on identical cases. An eval stays reproducible over time under three conditions: its dependencies are pinned, its environment is specified, and the case set and the grader (the function or judge that turns an output into a score) are versioned together as one unit. Your rewrite produced a new version of that unit, so last quarter's baseline belongs to a different version than the scores you get now.